An always-on service and a handler for one work item are the two shapes that SDK worker code takes in a self-hosted Claude Managed Agents environment. The first keeps polling Anthropic's work queue, dispatching and executing tools until cancelled. The second does no polling and services a single item that has already been claimed. Both come from the same Anthropic SDK class, `EnvironmentWorker`: call `.run()` for the continuous loop, and `.handle_item()` / `.handleItem()` / `.HandleItem()` for the single item.